**Call queue phone number operations in the Zoom Phone API**

`assignPhoneToCallQueue`, `unassignAPhoneNumCallQueue` and `unAssignPhoneNumCallQueue` manage the phone numbers of a Zoom Phone call queue. The first assigns numbers with POST. The two DELETE operations have similar IDs but different reach: `unassignAPhoneNumCallQueue` unassigns all phone numbers, and `unAssignPhoneNumCallQueue` unassigns the single number given by `phoneNumberId`. This mapping comes from the Phone reference of the partner-built Zoom plugin in Anthropic's knowledge-work-plugins repository.

```
POST   /phone/call_queues/{callQueueId}/phone_numbers                   assignPhoneToCallQueue
DELETE /phone/call_queues/{callQueueId}/phone_numbers                   unassignAPhoneNumCallQueue
DELETE /phone/call_queues/{callQueueId}/phone_numbers/{phoneNumberId}   unAssignPhoneNumCallQueue
```